**What's Honk?**

Honk is a background coding agent that Spotify built, and it runs on the Agent SDK. Spotify's Chief Architect & VP of Engineering, Niklas Gustavsson, described how the company built it in his Code with Claude session on scaling developer experience to teams and agents. The session's description set Honk against a shift at Spotify, where 96% of engineers coded with AI and the constraint had moved from writing code to orchestrating it. Spotify connected Honk to two of its systems, the Fleetshift migration platform and the Backstage software catalog.